An AI industry digest summarizes reports that companies post online as PDFs. Its pipeline downloads each report, encodes it, and sends it on, all so that readers can get summaries tied to page numbers.

The download and encoding steps can go. Claude API citations accept a hosted PDF by address: the Messages API `document` block takes a `source` with type `url` and a `url` field. In a Python SDK request, the block looks like this:

```python
{
    "type": "document",
    "source": {
        "type": "url",
        "url": "https://assets.anthropic.com/m/1cd9d098ac3e6467/original/Claude-3-Model-Card-October-Addendum.pdf",
    },
    "citations": {"enabled": True},
}
```

The block goes in a user message's content, alongside a `text` block with the request for a summary. Setting `"citations": {"enabled": True}` makes the response include references to supporting passages, identified for PDFs by 1-indexed page numbers.